# Why Zero Data Retention turns some Claude Code features off

Zero Data Retention (ZDR) for Claude Code is available to qualified accounts on Claude for Enterprise. Under ZDR, Anthropic processes prompts and model responses from Claude Code sessions in real time and does not store them after the response is returned, except where needed to comply with law or combat misuse.

Some features can't work without keeping conversation content. When ZDR is enabled for a Claude Code organization, those that require storing prompts or completions are disabled automatically at the backend level. Each one has its own storage dependency.

**Cloud sessions** need session data on the server, including conversation history with prompts and completions. They are disabled under ZDR, and that includes cloud sessions started from the Desktop app. The unified Chat and Cowork experience requires cloud sessions, so it is disabled too.

**Remote Control** syncs a conversation across devices by storing the session transcript on Anthropic servers, which is why ZDR blocks it.

**Claude Tag** retains channel memory and session transcripts, so a ZDR organization can't use it.

**Artifacts in Claude Code**, including Claude Docs and Claude Sheets, must store their content on Anthropic-operated infrastructure, and they are disabled for that reason.

The list is open-ended. A future feature may also be disabled under ZDR if it requires storing prompts or completions.